Before an aquarium-maintenance company's agent sees a client folder, a homemade script converts everything to plain text. It breaks often, because technicians drop in tank photos, PDF pump manuals and a Jupyter notebook of water readings.

The conversion script exists only because the developer assumed that the agent can open nothing but text. In Claude Managed Agents, the `read` tool of the prebuilt `agent_toolset_20260401` reads a file from the local filesystem, and that covers text, images, PDFs and Jupyter notebooks. This entry provides `read` with the other local tools and leaves the web tools off:

```json
{
  "type": "agent_toolset_20260401",
  "configs": [
    { "name": "web_fetch", "enabled": false },
    { "name": "web_search", "enabled": false }
  ]
}
```

In a `cloud` environment Anthropic runs `read` on the session's container. In a `self_hosted` environment, the company's own worker supplies and runs the file tools.